**Where does the off switch for multi-tool responses live?**

My tools write to shared state, and I'd like the Claude API to stop handing me several calls in one response. I've scanned the request fields next to `model` and `max_tokens` and see nothing.

**Answer:** You won't find it at that level, because it isn't a top-level request parameter. Parallel tool use is enabled by default, and you disable it with a field nested in the `tool_choice` object:

```json
{"type": "auto", "disable_parallel_tool_use": true}
```

What the flag does depends on the `type` beside it. With `auto`, Claude makes at most one tool call per response. With `any` or `tool`, Claude makes exactly one, though models without forced tool use answer those two types with a 400 error.